A developer running a Claude-powered invoice-coding service wants a smaller bill, and her first idea is to split the work among several models: a planner, two workers and a reviewer. She has an eval, but she has not yet tried a different model or effort level on its own.

In an eval-driven cost-reduction search for a Claude app, that team design is called a multi-model topology, and it is the last lever, Step 6. Caching health, the model×effort walk, prompt tuning on a frozen model and a final confirm run all come earlier. A topology is considered only after a task-shape preflight, a check that her task matches one of the documented exceptions, and the usual answer is never. She should finish the single-model steps first, then see whether a weak or constrained executor or a checkable artifact justifies the preflight.